**Q: Doing vendor paperwork. Which terms cover Claude Platform OAuth, and what's its release status?**

Claude Platform OAuth, which includes Linked billing (customers linking their Claude organization to pay for your app's usage), is a Beta Service, meaning prerelease software. Two sets of terms apply: your agreement with Anthropic, such as the Commercial Terms of Service (https://www.anthropic.com/legal/commercial-terms), and the Service Specific Terms (https://www.anthropic.com/legal/service-specific-terms).

Two cautions belong in your paperwork. The service's endpoints, parameters and behavior can change while the beta lasts, so an integration built today may need updates. Anthropic also warns that the service might not be suitable for production use.